**Using a warm clone that sits outside the base directory**

A clone of `acme/api` kept at `/volumes/warm/api` can serve a Claude Code self-hosted runner (the process that runs cloud sessions in your network, in public beta for Team and Enterprise plans) even though it isn't under `--base-dir`. Several conditions apply. The runner must run at `--capacity 1`. Runners don't share the clone: each has its own copy at an identical path. Each also begins on a fresh copy, unless it is a fixed-fleet runner pre-locked to one account through `--lock-to-account`. Expect tracked files to be reset per session. The flag takes the real path and is `--repository-folder`:

```
--capacity 1 --repository-folder acme/api=/volumes/warm/api
```